**Alert investigation routine (Claude Tag)**

Alert investigation is a Claude Tag routine in which Claude checks the alerting dashboard on a schedule and posts a first pass at diagnosis for anything new. It requires a monitoring connection such as Datadog or PagerDuty. Set it up in the Slack channel with:

```text
@Claude every two hours, check the alerting dashboard against its last state. For anything new, post when it started, what changed around then, and what to look at first.
```

The routine posts only when something changed, not after every check.